Seven steps take a PDF from unopened to annotated when Claude leads the markup. Open and Understand come first and cover displaying and reading the document. Propose, Apply and Review handle one batch of annotations, Iterate carries the cycle to the following section, and Finish ends the session. This sequence is the AI-driven default workflow of `/pdf-viewer:annotate`, a command in the PDF Viewer plugin from the GitHub repository anthropics/knowledge-work-plugins.